**Should I edit the eval between rounds too?**

*I figured improving my Claude-powered app and adjusting the eval go hand in hand, so each pass I tweak both a little.*

In eval hill-climbing, the workflow behind `/claude-api hillclimb`, only one of those two moves. The eval stays fixed, and the app's codebase is what you change. A single iteration has four parts: run the eval, read the failures, change something in the codebase, and run the eval again. Holding the eval still lets you compare one round's score with the next and work out which change produced which effect. If you alter both at once, a shift in the score could come from either edit. At the end, the figure that counts is the test-set delta versus the starting point.